**Vetting the key inside a borrowed tool**

A flower-delivery startup adopts a contractor's utility for checking signatures on its Access Transparency transparency log (beta). The utility ships with a public key baked in, and the contractor's only evidence for it is that the API returned it.

That evidence is insufficient. Appearing in `GET /v1/compliance/transparency_log/keys` on the Compliance API does not make a key legitimate. Anthropic publishes a table with the fingerprint of every key that signs checkpoints (the log's signed statements), and any key absent from it is not legitimate, whatever the endpoint says.

The table sits outside the API on purpose, so the serving path cannot alter it. It works for a key pinned by tooling as well as one saved from an earlier `GET /keys` response. Compute the SHA-256 of the key's DER `SubjectPublicKeyInfo` and look for that fingerprint in the table.